**Email-agent demo from Anthropic: what syntax for citing a message, and why?**

The format is `[email:MESSAGE_ID]`. The guide file email-agent/agent/CLAUDE.MD in anthropics/claude-agent-sdk-demos tells the agent to write email references this way because they are clickable in the demo's UI. The message ID keeps its angle brackets inside the square brackets, as in the guide's made-up example:

```
[email:<abc123@example.com>]
```

The reference therefore starts with an opening square bracket and `email:`, continues with the message ID wrapped in `<` and `>`, and ends with a closing square bracket. This rule is one of the guide's output formatting guidelines for presenting email results.